Priya sells ceramic planters through several sales channels, and her stock sits in more than one warehouse run by ShipBob. She wants to ask Claude a question about her business and have the answer reflect current data from all of those places at once.

The ShipBob connector, listed in the Claude marketplace, is made for this. It links Claude to a merchant's ShipBob account and gives Claude live access to four kinds of data: orders, inventory, products and shipments. That access covers every channel and every fulfillment center on the account, so a question from Priya is not limited to one storefront or one warehouse.

To start, she opens the ShipBob listing in the Claude marketplace and selects "Add to Claude". The listing sums the connector up as "Your orders, inventory, and shipments from any prompt".